Balances and fees are among the Coinbase account details that a user can check from within Claude, and each has a tool named for it: `coinbase_balance` and `coinbase_fees`. A third tool, `coinbase_agent_controls_get`, appears in the same list. These three are part of a set of 14 tools that make up the Coinbase connector, a read-only integration for viewing a Coinbase account in Claude.